An operations manager at a Medicaid managed care plan has one worry about automating authorization reviews: if a data lookup fails halfway through, will the tool fill the gap with invented values and carry on?

The Prior Authorization Review Skill (`prior-auth-review-skill`, in the anthropics/healthcare GitHub repository) addresses this in its instructions. The skill runs as two subskills, or stages, and gets provider, diagnosis and coverage data through MCP connectors. It lists five mistakes for Claude to avoid:

1. Generating fake data when MCP queries fail.
2. Skipping prerequisite checks.
3. Overwriting existing files without checking.
4. Proceeding if the current subskill had errors.
5. Calling the ICD-10 MCP, the diagnosis code connector, multiple times for the same codes.

The first and fourth items cover the manager's case. The skill's recommendations are drafts, and the payer remains responsible for all final authorization decisions.